# The check that a self-hosted Agent Proxy sends before forwarding a request

Claude Tag sessions in a self-hosted environment run on runners inside your network. Their outbound traffic can go through a self-hosted Agent Proxy, a proxy that you run yourself and that is in public beta. When a session sends a request over HTTP or HTTPS, the proxy forwards nothing at first. It sends Anthropic a check, which is a description of the request. Requests to the Anthropic API itself can go through without a check of their own.

The check includes the request's method, scheme, host, port, path, and content length. It also holds a random request ID, the features the proxy supports, and a credential for the session. By default, the whole query string goes too, along with every header the proxy doesn't remove, values included. Cookies therefore reach Anthropic, and so do API keys carried in any header other than `Authorization`.

Two headers come out before the check is sent: the session's `Authorization` and `Proxy-Authorization`. Anthropic receives the name `Authorization` without its value, and when the proxy forwards that header, it sends it only to the request's own host. The credential for the session is a separate item that still reaches Anthropic in its own field.

Request and response bodies aren't in the check today. They pass directly between the proxy and the host, with two qualifications. GitHub traffic that the proxy relays to Anthropic includes bodies. And when the host is one of Anthropic's, the request reaches Anthropic or the provider that serves the site, body included. A third-party provider serves `code.claude.com/docs` and `claude.com/docs`, for example.